Organization type decides which role names can be used to filter users in the Anthropic Terraform provider (public beta). In a Claude Enterprise organization the choices are `user`, `owner`, `primary_owner`, `membership_admin` and `managed`. In a Console or API organization they are `user`, `developer`, `billing`, `admin` and `claude_code_user`. These names go in the `roles` argument of the `anthropic_organization_users` data source.

```hcl
# Claude Enterprise organization
data "anthropic_organization_users" "owners" {
  roles = ["owner", "primary_owner"]
}
```